**Q: I record some calls with the Vibe AI app, not Vibe Bot. I'm assuming the Vibe AI plugin for Claude only reads Vibe Bot recordings. Is that right?**

No, recordings from the app are covered too. The Vibe AI plugin's Claude marketplace listing names three ways a meeting or call can be captured: Vibe Bot, Vibe Dot or the Vibe AI app. From meetings and calls captured with any of those three, the plugin pulls what was said, what was decided and what was assigned. The short tagline on the listing mentions only Vibe Bot and Vibe Dot, which may be where the impression comes from, but the fuller description adds the Vibe AI app and refers to calls as well as meetings.